**Q: My lock in `orgPluginSettings` does nothing for one server. The name matches. We also list that server in `managedMcpServers`. Related?**

Very likely. Claude Desktop on 3P ignores an `orgPluginSettings` entry when a `managedMcpServers` entry is for the same server. The match is made on the same URL, and otherwise on the same name. In that situation, the place for your tool locks is the `toolPolicy` of the `managedMcpServers` entry, so move them there.

One exception depends on the operating system. If the `managedMcpServers` entry is a local (`stdio`) server and it has no `command` on a given operating system, the `orgPluginSettings` entry does apply on that operating system. In a mixed fleet, the locks that take effect can therefore come from different keys on different devices.